# Claude's Memory Before and After the Move to Entries

Memory is the feature of Anthropic's Claude product that holds what Claude remembers about a user from one conversation to the next. Anthropic announced a redesign of it in a changelog post titled "Claude's memory is now a set of entries, not a daily summary."

| | Earlier design | Current design |
|---|---|---|
| Form | One summary | A set of separate entries |
| Organization | Everything in that single summary | Each entry filed under a category |
| Timing of updates | Written once a day | Updated while the user is talking |

**Form and organization.** The single summary has been replaced by individual entries, and every entry belongs to a category. Anthropic's screenshot of the Claude Settings dialog, with Memory selected, shows entries grouped under Habits and People.

**Timing.** The old summary followed a daily schedule. Under the new design, Claude both reads its entries and updates them during the conversation itself. Anthropic describes the result this way: "what you say can carry into your next conversation right away." The wording is "can carry," which describes what the design makes possible and does not promise that every remark will be carried over.

**User control.** The controls for memory are in Settings > Your Claude. A user who opens that location has three options: review the memory, edit it, or turn memory off.